**I'm new to building these integrations. When my server returns a case or a document to the Claude for Legal plugins, what should come back besides the text itself?**

Return provenance, meaning the information that shows where a result came from. Anthropic's connector guide for Claude for Legal (CONNECTORS.md in anthropics/claude-for-legal) lists three items for an MCP connector's results: the source, the date retrieved and a citation-ready identifier. The reason lies in how the plugins work: they tag every citation by source, and the guide says the connector "should make that possible." If your search tool returns a court opinion, for example, it should also report which source supplied it, when it was retrieved and an identifier usable in a citation.